Affinity's listing in the Claude marketplace makes a claim about how much of a firm's data reaches Claude. It says: "Every email captured, every meeting logged, every relationship scored by your firm is now available directly in the conversation." The conversation meant here is the user's conversation with Claude.